**Can I read our usage tier off the badge on the Rate limits page? We're on Claude Platform on AWS.**

That badge won't tell you. On the Claude Console **Rate limits** page, every Claude Platform on AWS organization shows **Custom tier**, no matter which usage tier it's on. A newly created organization, which is placed on the Start tier, displays the same label as one that has moved up.

A usage tier is the fixed step that sets your rate limits and monthly spend cap. Since the badge reads the same at every step, seeing **Custom tier** isn't evidence of an upgrade, and an unchanged badge isn't evidence that your tier stayed put.